Claude in Microsoft Foundry offers both 5.2 models, and both run on Anthropic infrastructure. Claude Fable 5.2 has the model ID `claude-fable-5-2` there. Claude Mythos 5.2 has the model ID `claude-mythos-5-2` and is limited to organizations verified through Anthropic's verification programs, such as the Cyber Verification Program. These IDs match the ones used on the Claude API.